Removing a record from the books has a named tool for each of ten record types. Bills and their payments have `delete_a_bill` and `delete_a_bill_payment`; charges, reimbursements and usage records have `delete_a_charge`, `delete_a_reimbursement` and `delete_a_usage_record`; contracts and credit memos have `delete_a_contract` and `delete_a_credit_memo`; customers, products and vendors have `delete_a_customer`, `delete_a_product` and `delete_a_vendor`. These deletion tools are listed for the Rillet plugin in the Claude marketplace, which links Claude to a Rillet general ledger.